A volunteer archivist for a local arts community has no money for professional researchers and asks where AI-assisted studies might be heading. Audience Strategies, maker of the "State of Electronic Music" report, set out its expectations in Anthropic's case study. As Claude's capabilities evolve, the team looked forward to incorporating historical material from previous editions for longitudinal analysis, meaning study of how the industry evolves over time. It also expected Claude to help identify research gaps proactively and suggest missing perspectives. Both were anticipated uses. Founder David Boyle described the approach as "not replacing human expertise but amplifying it." He also said, "Industries and communities that historically lacked resources for professional research can now tell their stories with unprecedented depth and authority."